**Four lines that show an outside firewall works**

When `outside IPv4`, `outside IPv6`, `ping to 1.1.1.1` and `internal upstream` all finish with `is blocked`, a firewall outside a Claude Code self-hosted runner's VM is blocking the paths it should. Expect the same ending for `Anthropic API`, except where direct API access is open. To get a meaningful result, enable the firewall's outbound rules for a throwaway VM and test as root, whom the runner egress rule lets through. The lines come from `egress-check.sh`, the egress check script for the self-hosted Agent Proxy, a public beta feature.